**Where fetchable URLs may come from**

Knowing where a Claude Managed Agents agent's `web_fetch` tool may take its URLs from requires one attribute in Terraform. A null result there means the setting was never set, in which case every source of URLs is allowed. Any value that is present arrives as an object, since the object form is always used. The Anthropic Terraform provider, a public beta, names this read-only attribute `url_sources` in its `anthropic_beta_agent` data source, inside the `tools.agent_toolset_20260401.configs.web_fetch` block.